**Q: I remember a null byte in a file path killing the entire turn in Claude Code. Is that still how it works?**

That was the behavior before Claude Code v2.1.281. In those versions, a null byte in a path given to Read, Write, Edit, or NotebookEdit ended the whole turn with an error naming `Path contains null bytes`, and the tool never ran.

From v2.1.281, a null byte in such a path fails only that tool call. Claude gets an error such as `Read file_path cannot contain null bytes (\0). Remove the null byte and try again.` as the tool's result, and the turn carries on. Glob and Grep also check their path or pattern arguments for null bytes. You have nothing to do when the newer message appears.